**Embedded shell commands that do not run in a slash command**

When shell commands embedded in a Claude Code slash command produce nothing, try the same command directly in a terminal, for instance `date`. Also inspect the command file: check its `allowed-tools` frontmatter field, and confirm the bash execution marker (`!` followed by a backtick) is present.

```bash
grep "allowed-tools" .claude/commands/my-command.md
grep '!\`' .claude/commands/my-command.md
```

These steps answer the issue titled "Bash commands not executing" in `testing-strategies.md`, within the command-development skill of the plugin-dev plugin in anthropics/claude-plugins-official.